# Four mistaken assumptions about Claude Console access on Claude Platform on AWS

**"IAM actions cover every page in the Claude Console."** They cover only what passes through the AWS gateway. That group is Files, Skills, Batches, Sessions, Environments, Credential vaults, Memory stores, Webhooks, Encryption keys, Workspaces (apart from spend limits), and Agents (apart from the **Observability** tab). Requests from Usage, Cost, Logs, HIPAA compliance, and Spend limits reach Anthropic directly and skip IAM action checks. So do Rate limits, Agents overview, and Compliance, with one gateway-backed element each: the **Request higher limits** button, the list of agents, and the **Compliance API** toggle.

**"The Console role alone decides what someone can manage."** The two roles set a baseline. **Admin** grants access to all Console pages and settings available for Claude Platform on AWS, and **Developer** grants read access to usage, cost, and rate limit information. On pages such as **Workspaces**, **Agents**, and **Credential vaults**, the principal's IAM policies determine what either role can view and manage.

**"One conditional statement is enough to block the Admin role."** It is enough only when no other statement allows `aws-external-anthropic:AssumeConsole`, the permission used to sign in. Allow it exclusively in a statement with a condition on `aws-external-anthropic:Capability` (`admin` or `developer`). A second statement that allows it, for instance one allowing `aws-external-anthropic:*`, lets the principal select both roles.

**"The Logs page shows what was sent to Claude."** Log entries contain neither prompts nor responses. The **Logs** page lists metadata for each request, such as time, model, workspace, token counts, and status, and it requires the Admin role.